**`analytics-usage-cost-2026-08-24`: what this identifier refers to**

The string `analytics-usage-cost-2026-08-24` names the beta header that applies when a Usage and Cost Analytics API report includes chat and session tags. Those tags label work done outside claude.ai projects, namely chats and Claude Code or Cowork sessions, so that a report by a tag such as a cost code covers projects, chats and sessions. Eligible Claude Enterprise organizations are the ones with access to this beta.